The lesson reflection in "AI roles as Delegation outcomes", from the Claude Academy course "AI Fluency for Creative Work", poses two sets of questions. The first concerns the touchpoint map, the learner's record of where AI shows up in their practice: did anything in it come as a surprise, and had the learner been avoiding looking on purpose? The second concerns the five AI roles: which felt most comfortable to claim, which would the learner hesitate to say out loud to a client or peer, and what is behind that hesitation?